**Which organization a key may name when listing Plugin versions**

An Admin API key with only the `read:plugins` scope gets a 404 if it names an organization other than its own while listing a Plugin's versions. The same holds for every key except a `read:org_audit` or `read:compliance_org_data` key created for all of a parent organization's linked organizations. A key that has no organization of its own has to name one on each request. The parameter involved is `organization_id` on List Plugin Versions, part of Anthropic's Plugins API (Claude Enterprise only).